# Support questions about Linked billing spend caps

These answers cover Linked billing (Claude Platform OAuth, beta, Claude API), in which an app bills requests to a customer's Claude organization.

**What exactly is the app's spend cap?**
It is a monthly US dollar limit on what that one app can bill the customer. On the approval page it appears under the name monthly spend limit.

**Is that the Monthly spend limit under Spend limits?**
No. The setting under Spend limits governs everything the organization uses. The app's cap is a different number and may even be the higher of the two.

**Our bill is lower than the cap. How did we reach it?**
The cap measures token costs and web search fees at list prices. A negotiated discount isn't subtracted, so the two totals can differ, and a discounted customer can arrive at the cap before the bill shows that amount.

**Why did the total finish above the cap?**
The cap doesn't cut off work in progress. The request that goes over is still answered, and anything already running is completed. An app that runs many requests simultaneously can exceed the cap by a larger margin.

**Is there a warning beforehand?**
Anthropic emails members with the Admin or Billing role twice: when spend gets to 80 percent of the cap and when it gets to the cap. A cap of $0 USD is the exception and produces no such emails.